`path` on the `anthropic_beta_memory` resource (Anthropic Terraform provider) locates a memory inside its memory store, for example `/projects/foo/notes.md`. It is case-sensitive, begins with `/` and has 1 to 20 segments. No segment may be empty, `.` or `..`. The value must be in Unicode Normalization Form C and no longer than 1,024 bytes. Control characters, format characters, and the line and paragraph separators U+2028 and U+2029 are not allowed.

```terraform
path = "/runbooks/flaky-jobs.md"
```